Four people on a greenhouse-monitoring project look at the same agent's history with four different tools. One writes Python, one pokes at the API with curl, one prefers the command line, and one maintains a Go service. They keep pasting each other snippets for showing only tool activity, and the option never has the same name twice.

All of them are using the event-type filter for listing past session events in Claude Managed Agents (beta). Its spelling depends on the interface:

| Interface | Filter name |
|---|---|
| Python | `types` |
| curl | `types[]` |
| CLI | `--type` |
| C# and Go | `Types` |

The CLI flag is singular, curl adds square brackets, and C# and Go capitalize the name. In each case the filter returns only the event types you specify, such as `agent.tool_use` and `agent.tool_result`.